Interrupting a Claude Managed Agents session does not guarantee that a pending custom tool stays idle. In the Python code below, `approved_by_user` is the developer's function that asks a person for approval:

```python
approved = approved_by_user(event.name, event.input)
```

If an interrupt closes the call while that function is waiting and the person then approves, the tool still executes. This flaw belongs to the simple streaming loop. The reference custom tool loop, which tracks each call from the session's events, corrects it.